Mei, a product manager for a chemistry homework helper, wants a weekly count of how many answers came from a substitute model instead of the one her team asked for. Her engineers need a reliable yes-or-no signal for each response.

Her app uses server-side fallback in the Claude beta Messages API, an opt-in retry on one or more substitute models when the requested model declines for policy reasons. Whether a fallback model served the response is signalled by the presence of a `BetaFallbackMessageIterationUsage` entry in `usage.iterations`, the per-iteration token usage breakdown.

The engineers scan that array for each response and count it as fallback-served when an entry of that kind is present. Counting `message` entries would not answer Mei's question, because a declined hop and the serving hop's earlier tool-loop iterations both produce ordinary `message` entries.